Most jobs at a landscaping firm's design app call for the same two helpers, a plant selector and a cost estimator. Now and then a client asks for something odd, such as a koi pond, and the developer doesn't want to prebuild a helper for every oddity.

Claude Managed Agents (beta) covers both cases through the `subagents` member of the `multiagent_20261001` block. The recurring helpers go on the roster, an optional list of up to 20 existing agents that the lead agent delegates to directly:

```python
"subagents": {"type": "enabled", "predefined_agents": [...]}
```

For the rest, `subagents.inline_agents` defaults to `{"type": "enabled"}`, which lets the lead agent also delegate to agents it defines itself. The developer leaves that setting alone. Changing it to `{"type": "disabled"}` would limit delegation to the roster, which must then hold at least one agent or the request is a 400.